**"Resumed from a summary to save usage" in Claude Code**

Seeing `Resumed from a summary to save usage` after resuming a Claude Code session means the session was compacted. If you don't want that to happen automatically, add this to settings.json on v2.1.290 or later:

```json
{
  "idleCompaction": false
}
```

The same value also stops Claude Code from compacting a long conversation while it sits idle, since the `idleCompaction` key covers both the summary on resume and idle compaction.